No new key is needed to set up customer-managed encryption keys (CMEK) for Claude if you already have one in Google Cloud KMS. The path for an existing key has two parts: label it first, then grant Anthropic's service account the roles `roles/cloudkms.cryptoKeyEncrypterDecrypter` and `roles/cloudkms.viewer` on the key. Skipping the label, or setting it to anything other than `true`, makes verification fail. The label that Anthropic's check requires carries your Anthropic organization ID in lowercase: `anthropic-org-<ORGANIZATION_UUID>=true`.